Claude Tag can check a named document for a topic so that you do not have to re-read it. In Slack, give it both the document and the question:

```text
@Claude does the launch plan cover the EU rollout? Quote the relevant section if it's there.
```

The instruction "Quote the relevant section" turns a yes/no answer into evidence. Documents in Google Drive, Notion or Confluence are searchable only when the channel has a "Knowledge and docs" connection.